A Zoom integration that still authenticates with the legacy JWT method is told to move to Server-to-Server (S2S) OAuth. JWT is labelled deprecated and appears crossed out beneath the four supported OAuth flows, with S2S OAuth named as the migration target. This instruction comes from the authentication-flows guide in the rest-api skill of the partner-built Zoom plugin, hosted in Anthropic's knowledge-work-plugins GitHub repository.